Server certificate verification is the check Anthropic performs on your proxy in the TLS session of a Claude Enterprise MCP tunnel. Anthropic verifies the proxy's server certificate against the tunnel's certificate authority (CA) certificates, counting only those that are neither revoked nor expired. A tunnel with no CA certificate gets no connection from Anthropic. Both private keys involved, the CA's and the server certificate's, remain with your organization.